**Saving a repeatable way of working in Claude**

When a task follows the same steps each time, or a particular tone or format is needed now and then on request, the instructions can be stored in Claude for reuse. There is also a way to capture a task by demonstration: on most paid plans, a person performs it once while recording in the Claude desktop app and saves the result. In both cases, what gets saved is called a skill.